**Subagents in the claude-automation-recommender skill**

The claude-code-setup plugin, published in Anthropic's claude-plugins-official repository on GitHub, contains a skill called claude-automation-recommender. Claude uses it to scan a codebase and recommend Claude Code automations. One of the skill's reference files, `subagent-templates.md`, covers subagents, which it defines as specialized Claude instances that run in parallel. Each one has its own context window and its own tool access, and the file calls them ideal for focused reviews, analysis or generation tasks.

Eight templates are catalogued, sorted into three groups:

- **Code Review Agents:** code-reviewer, security-reviewer and test-writer.
- **Specialized Agents:** api-documenter, performance-analyzer and ui-reviewer.
- **Utility Agents:** dependency-updater and migration-helper.

The catalogue is not presented as complete. A note in the file says: "These are common patterns. Design custom subagents based on the codebase's specific review and analysis needs."

For tool access, the reference defines three levels that build on each other. Read-only access consists of Read, Grep and Glob and is intended for reviews and analysis. Writing access adds the Write tool, for code generation and docs. Full access further adds Bash, for migrations and testing.

A subagent's definition is a Markdown file, one per agent, stored in the `.claude/agents/` directory. The reference illustrates the layout with three of its templates:

```
.claude/
└── agents/
    ├── code-reviewer.md
    ├── security-reviewer.md
    └── test-writer.md
```